**Opting in to API-side retries of refusals from Python**

Having the Claude Messages API rerun a refused request on a second model requires an opt-in, because server-side fallback is still in beta. The opt-in is per request, so sending it once does not cover later calls. Python SDK code goes through the beta namespace, `client.beta.messages.create`, and the value to send is `server-side-fallback-2026-07-01`.

```python
client = anthropic.Anthropic()

response = client.beta.messages.create(
    model="claude-opus-5-5",
    max_tokens=1024,
    fallbacks=[{"model": "claude-opus-5"}],
    messages=[{"role": "user", "content": "How do I prevent buffer overflows in C?"}],
    betas=["server-side-fallback-2026-07-01"],
)
```